`CLAUDE_CODE_NEW_INIT` is an environment variable that switches Claude Code's `/init` command to an interactive multi-phase flow. Set it to `1` before running `/init`, either in the `env` block of a settings file or in your shell:

```bash
export CLAUDE_CODE_NEW_INIT=1
```

With it set, `/init` asks which artifacts to set up (CLAUDE.md files, skills and hooks), explores your codebase with a subagent, fills gaps through follow-up questions, and presents a reviewable proposal before writing any files. The variable only changes how `/init` runs, so you can leave it set.